"Open the attendance app" is the whole prompt, yet a yoga studio's developer sees thousands of input tokens on the first call to Claude Sonnet 5, before any screenshot has been sent. She suspects a bug in her request builder.

The tokens come from declaring Claude's computer use tool. A `computer_toolset_20260801` entry with its default members adds about 4,500 input tokens to a request: about 4,590 on Claude Sonnet 5 and about 4,520 on the other supported models. They cover the definitions of the member tools (such as `screenshot`, `left_click`, and `type`) and the tool use system prompt.

Her environment doesn't implement `zoom`, the member that lets Claude inspect a region at full resolution, so she disables it with `configs` and removes about 410 of those tokens:

```json
{
  "type": "computer_toolset_20260801",
  "configs": {
    "zoom": { "enabled": false }
  }
}
```